**What a contributor to the Ruby SDK agrees to**

Contributing to the GitHub repository anthropics/anthropic-sdk-ruby carries a licensing agreement: the act of contributing means accepting the license under which the work will be placed. For the Anthropic SDK for Ruby, the contributing guide names that license as the Apache License, Version 2.0, and points readers to the repository's `LICENSE` file.